**Q: A colleague mentioned "meta-summarization" with Claude. Is that an API setting I switch on?**

It is a technique you write in your own code, described in the Claude Cookbook's summarization guide. There are three steps. First, break the document or documents into smaller, manageable pieces called chunks. Second, process each chunk separately so that it gets its own summary. Third, combine those chunk summaries into one meta-summary that covers the entire document.

The guide's Python example, `summarize_long_document`, summarizes each chunk with `claude-haiku-5-5`. It then joins the interim summaries into a final prompt and sends that to `claude-sonnet-5-5` through `client.messages.create`, asking for one coherent overall summary.